# Four mistaken beliefs about managing Claude Enterprise plugins

Each belief below concerns the Plugins API, which is available to Claude Enterprise organizations and not to Claude Console organizations or those with HIPAA readiness enabled.

**"Sending the version that is already served does nothing."** On an unpinned plugin, passing the current version as `served_version_id` to `POST /v1/organizations/plugins/{plugin_id}` pins it. The plugin then shows `served_version_pinned: true`, later uploads stop being served automatically, and the pin is irreversible. On a plugin that is already pinned with no version waiting, the request alters no field, records no event and does not check the version's scan. It still sets the pin through the API, and no field shows that.

**"A bad version can be deleted."** `DELETE /v1/organizations/plugins/{plugin_id}` removes the whole plugin with every version and file, permanently, just as an administrator's delete in claude.ai does. The API offers no delete for a single version.

**"Any plugin in the inventory can be deleted through the API."** The marketplace decides. Plugins in a `manual` marketplace can be deleted. A plugin in a marketplace synchronized from Git returns `400`; remove it from the repository, or remove the marketplace in claude.ai.

**"Setting `not_available` cuts a plugin off from its marketplace default for good."** An installation setting controls who can use an organization-owned plugin, and a plugin can inherit its marketplace's default. Writing an organization-wide setting such as `not_available` gives an inheriting plugin a setting of its own. Removing that organization-wide setting later, through `DELETE /v1/organizations/plugins/{plugin_id}/installation_settings/{target}`, returns the plugin to the marketplace default. A group's setting still overrides the organization-wide value for that group's members.